**Q: I maintain tooling for several clouds. On which platforms can I call the skill deletion endpoint, and how much differs between them?**

Anthropic gives example requests for the beta Delete Skill endpoint on four platforms. Every one sends `DELETE` to a URL ending in `/v1/skills/{skill_id}`, while the base URL and credentials vary:

- The Claude API uses `api.anthropic.com` with an API key as a bearer token.
- Claude Platform on AWS uses `aws-external-anthropic.$AWS_REGION.api.aws` with SigV4 signing.
- Google Cloud (Anthropic managed) uses `claude.googleapis.com`, with project and workspace in the path, and a gcloud access token.
- Microsoft Foundry uses `$ANTHROPIC_FOUNDRY_RESOURCE.services.ai.azure.com/anthropic` with an `api-key` header.

All four examples send `anthropic-version: 2026-10-21`.